**The fallback model and safeguard flags in Claude Code**

The fallback model is the model that Claude Code switches to when a safeguard flags a message. Version 2.1.361 (January 6, 2027) changed the timing: in most cases Claude Code moves to the fallback model at once, where it previously asked the same model again first. If there is no fallback model, the turn ends.